The Engineering Spikes plugin, by Lex from SigmaStudioz, has three jobs according to its Claude marketplace listing. The first is planning engineering spikes that are timeboxed, meaning limited to a set amount of time. The second is tracing evidence to decisions. The third is delivering documents for Confluence, with the stakeholder document kept separate from the technical one. In the listing's own words, the plugin is there to "Plan timeboxed engineering spikes, trace evidence to decisions, and deliver separate stakeholder and technical documents for Confluence."